Before a quarterly review, a finance director asks her company's Claude Enterprise admin what exactly can be checked about Claude running in their spreadsheets and presentations. The admin needs an accurate list to answer her.

In the Claude Enterprise security center, the controls for Claude for Microsoft 365 (Claude in Excel, Word, PowerPoint, and Outlook) cover four areas. The first is who has access to Claude for Microsoft 365. The second is whether Claude can work across Office apps. Code execution is the third, and Microsoft Purview sensitivity labels are the fourth. Anthropic announced this coverage in the Claude changelog on December 16, 2026.

The admin opens Organization settings > Security posture, reviews those four areas beside the organization's other Claude settings, and reports back to the director.